# One codebase, many hosts: portability in the MCP Apps SDK

An MCP App is interactive UI that an MCP server renders inside a conversation. The program that displays it is called the host. Claude is one host, and other hosts also support MCP Apps. The MCP Apps SDK lets a single codebase run in all of them, and it does so in two places.

The first place is the server. A developer registers each tool with `registerAppTool()` and each resource with `registerAppResource()`. These two helpers produce the metadata for each host, so one registration covers every host and the developer does not write that metadata separately.

The second place is the app itself, the UI code that runs inside the host. There the developer calls `App.connect()` and passes no transport argument. With the argument left out, the SDK works out which host it is running in and selects the transport.

One value stays host-specific. The `Resource._meta.ui.domain` field, often shortened to `ui.domain`, names the sandbox origin from which the app is served. Every host sets its own format for this field, so the value that Claude expects follows a rule particular to Claude. The field belongs on the content item returned by the server's `resources/read` handler, next to the rest of that resource's `_meta.ui`.

| Concern | Where it lives | How hosts are handled |
| - | - | - |
| Tool registration | Server | `registerAppTool()` generates each host's metadata |
| Resource registration | Server | `registerAppResource()` generates each host's metadata |
| Transport | App | `App.connect()` with no transport argument detects the host |
| Sandbox origin | `_meta.ui.domain` | Each host has its own format |